To reproduce the shape of Anthropic's orchestrated defect-search runs, start with a lead model at `high` effort and a single predefined subagent left at its default effort, which is `medium` on Claude Haiku 5.5 and `high` on Claude Sonnet 5.5. Have the lead model call the subagent one time per corpus part, no more than 25 simultaneously, and disable inline agents along with dynamic workflows. In that internal benchmark, the feature providing this delegation was Claude Managed Agents multiagent orchestration, of the type named `multiagent_20261001`.